**The setup component issued my certificate. Should I renew it by hand?**

Not with the procedure for your own certificates. If the setup component issues the server certificate for your Claude Enterprise MCP tunnel, your task is to check that renewal runs. Hand renewal belongs to the other case, where you supply your own certificates and no job renews them. Adding a certificate authority (CA) to the tunnel and checking each server certificate before deployment are also tasks for that own-certificates case.